Andy Fang named DoorDash's ultimate success metric for AI in engineering during his Office Hours interview with Boris Cherny: customer value delivered faster. The DoorDash co-founder and CTO noted that the work is not just engineering, since it involves design and cross-functional support as well. Proving the result, he said, means showing not only that code gets merged but also that customers see the product live faster.